The group endpoints of user management are where a developer obtains the `rbac_group_` IDs that the Plugins API uses. In a Claude Enterprise organization, an installation setting controls who can use an organization-owned plugin, and it can be set for the whole organization or for one group. When the setting concerns a group, that group is identified by its `rbac_group_` ID.